**How to submit a message batch and wait for it with the Claude Java SDK**

The Message Batches API runs Claude Messages API requests asynchronously. In Java, the first two steps are to create the batch and then check on it until processing ends.

**1. Build and submit.** Each entry in a batch is a `BatchCreateParams.Request` with a `customId`, a label of your choosing, and a set of params describing the call to the model.

```java
import com.anthropic.models.messages.batches.BatchCreateParams;
import com.anthropic.models.messages.batches.MessageBatch;

MessageBatch batch = client.messages().batches().create(BatchCreateParams.builder()
    .addRequest(BatchCreateParams.Request.builder()
        .customId("request-1")
        .params(BatchCreateParams.Request.Params.builder()
            .model("claude-opus-5-6")
            .maxTokens(16000L)
            .addUserMessage("Summarize climate change impacts")
            .build())
        .build())
    .build());

System.out.println(batch.id() + " " + batch.processingStatus());
```

The argument to `.params(...)` has to be a `BatchCreateParams.Request.Params`. A `MessageCreateParams` object is not accepted there. The builder will feel familiar anyway, since it has the same methods: `.model()`, `.maxTokens()`, `.addUserMessage()` and `.addTool()`.

**2. Poll.** The `MessageBatch` that comes back from `create` reports the status at that moment. To see progress, fetch the batch again by its ID and reassign the variable.

```java
while (!batch.processingStatus().equals(MessageBatch.ProcessingStatus.ENDED)) {
    Thread.sleep(60_000);
    batch = client.messages().batches().retrieve(batch.id());
}
System.out.println("Succeeded: " + batch.requestCounts().succeeded());
```

The loop uses `equals` because `processingStatus()` returns a class, not a Java enum. It sleeps 60,000 milliseconds, one minute, between checks. Expect most batches to end within 1 hour, and allow the loop to run for as long as 24 hours, which is the maximum.

When the loop exits, `requestCounts().succeeded()` tells you how many requests in the batch succeeded.